Helen leads a web agency and is reviewing tools for her team. Before anyone tries a privacy tool that works through Claude, she asks two questions: is it meant for a business like hers, and which laws is it aimed at?

The marketplace listing for the iubenda plugin for Claude answers both. It says that the plugin is built for founders, agencies and developers, so an agency is among the intended users. These are people who need to meet the requirements of the General Data Protection Regulation (GDPR), the EU ePrivacy Directive, the California Consumer Privacy Act (CCPA) and other US state privacy laws, and privacy rules across markets. Helen copies that list into her review notes as iubenda's statement of the plugin's audience and scope.